To test her new usage report, an engineer at a livestream-shopping startup runs a quick Claude Code session, makes a commit, and refreshes the report thirty seconds later. The commit isn't there. She begins rereading her parsing code for a mistake.

The likelier explanation is timing. Her report reads from the Claude Code Analytics API at `/v1/organizations/usage_report/claude_code`, and its metrics become available with a delay of up to 1 hour. The delay exists for consistency of the results, so activity from a moment ago may not be included yet.

A fair test is to wait at least an hour after the session and repeat the request with the same `starting_at` date. The delay also matters for scheduling: a job meant to capture a complete day should run an hour or more after that UTC day ends.